An office services administrator keeps an inventory spreadsheet and wants Zoom's records of workspace items to match it. A systems analyst agrees to write a sync job that adds, edits and removes entries.

In the Zoom Rooms API these records are workspace assets. The Zoom plugin's `rooms.md`, in anthropics/knowledge-work-plugins, lists five operations for them under the Workspaces tag:

```
GET    /workspaces/assets             Getallworkspaceassets
POST   /workspaces/assets             AddaWorkspaceasset
GET    /workspaces/assets/{assetId}   get_workspace_asset
PATCH  /workspaces/assets/{assetId}   PatchWorkspaceasset
DELETE /workspaces/assets/{assetId}   DeleteaWorkspaceasset
```

The job fetches all assets with GET on `/workspaces/assets` and creates missing ones with POST on the same path. For an existing asset it fills in `{assetId}`, then reads with GET, edits with PATCH or deletes with DELETE. None of these paths contains a workspace ID. The analyst should look up each operation's exact scopes on the Zoom API Hub before implementation.